Two nested loops form the heart of a wine-subscription service's import job: the outer one walks time buckets, and the inner one walks each bucket's `results`. That design matches the legacy Usage and Cost API, where `data` held buckets oldest first, empty ones included, and each entry mixed dimensions with metrics.

In the beta Usage and Cost Analytics API, one loop is enough. `data` is a flat list of rows ranked by `order_by`. Every row has its own `starting_at` and `ending_at`, keeps dimensions in a `group` object, and keeps metrics in `usage` or `cost`, depending on the endpoint. With the Python SDK:

```python
import anthropic

client = anthropic.Anthropic()

rows = client.beta.organization.analytics.cost.list(
    starting_at="2026-09-01T00:00:00Z",
    ending_at="2026-09-08T00:00:00Z",
    time_bucket_width="1d",
    group_by=["model"],
)

for row in rows:
    print(f"{row.starting_at} {row.group.model}: {row.cost.amount}")
```

Two old assumptions must go. Rows aren't chronological unless ordered by time, and a combination with no usage or cost produces no row at all.